Extensions are slow to get approved at the architecture practice where Hana works, and she wants Claude to look up tile prices across several supplier sites this week. Until now she has copied pages into the chat by hand.

Claude's built-in browser suits her, because there is nothing to install beyond the Claude desktop app itself. Claude works in the side panel of the app. The accounts available there are the ones Hana signs in to inside that browser or imports from another browser on her computer, so she logs in to her trade accounts in the side panel. The requirement to remember is that the desktop app needs to be open and online. Her practice is on a Team plan, where the built-in browser is on by default and an Owner or Primary Owner can turn it off.